A retired teacher planning a night of stargazing wants Claude to check online for upcoming meteor showers, but he can't find the switch. The setting is called "Web search," and it lets Claude search the internet when using a supported model such as Haiku 4.5.

1. Click the "+" button in the lower left corner of the chat window.
2. Find "Web search" in the dropdown and click it.
3. Look for the checkmark next to "Web search," which means it's enabled.

Clicking "Web search" again disables it and removes the checkmark, and he can re-enable it at any time. Two exceptions apply. The new Claude experience has no toggle, since Claude searches when it helps. On Team or Enterprise plan accounts, an Owner or Primary Owner must first enable web search for the workspace.